Writing AWS infrastructure as code, so that resources are declared in files instead of configured manually, is one of the jobs a Claude marketplace plugin is set up to support. CDK and CloudFormation are the two tools it names for that job. Developers looking for those skills will find them in AWS Core, a plugin for building, deploying, and operating AWS applications.